Suppose an email arrives from a new person whose signature gives no surname, and no calendar invite supplies one either. Salesforce requires a surname on a Contact, yet making one up is not allowed. The instruction in Anthropic's `crm-autopilot` skill, part of the small-business plugin, is to put the question to the business owner first and create the contact afterwards. The required field in question is `LastName`.